Claude Ship, Anthropic's product for automating GitHub pull requests, is meant to be rolled out one agent at a time, starting on one repo. Anthropic recommends beginning with Code Review: connect a GitHub repo, set a monthly spend limit, look at the average cost per review, then add more repos. PR Steward comes next, first in Manual mode, where a developer comments to start it. Once the team trusts PR Steward, it can be turned on by default.